Nineteen recordings are available to anyone who missed Anthropic's May 6, 2026 event in San Francisco. Viewers choose a track and then watch its talks, which Anthropic describes as "as fresh as the day they were presented." The recordings were made available after the event ended, and they are found at claude.com/code-with-claude/san-francisco, the page for Code with Claude San Francisco.